**Pointing a plugin at the tools you use**

Priya, a finance systems analyst, is setting up Claude to help with month-end close. The package she installed lists Snowflake, Databricks and BigQuery among its connections, and she wants its connections to match the systems her company really runs.

In Anthropic's anthropics/knowledge-work-plugins repository this change is called swapping connectors. Connectors wire Claude to external tools such as CRMs, project trackers and data warehouses via MCP servers. Each plugin keeps its tool connections in one file:

```
plugin-name/
├── .claude-plugin/plugin.json   # Manifest
├── .mcp.json                    # Tool connections
├── commands/                    # Slash commands you invoke explicitly
└── skills/                      # Domain knowledge Claude draws on automatically
```

Priya opens `.mcp.json` in the `finance` plugin and edits it to point at her specific tool stack. Editing the file is the method because every plugin component is file-based, with no build steps.